**Q: The example I found says `AnthropicAWS`, but I write Ruby and my teammate writes C#. Is the class called the same thing for us?**

No, the spelling changes with the language. The Anthropic SDK supports Claude Platform on AWS through a client named `AnthropicAWS`, which is in beta. These languages use their own form of the name:

| Language | Client |
| --- | --- |
| Ruby | `Anthropic::AWSClient` |
| C# | `AnthropicAwsClient` |
| TypeScript | `AnthropicAws` |
| Go | `anthropicaws.NewClient()` |
| Java | `AwsBackend` |
| PHP | `Anthropic\Aws\Client` |
| Rust | `aws::Client` |

Copy the capitalization exactly, since Ruby writes `AWS` where C# and TypeScript write `Aws`. The `AnthropicBedrock` and `AnthropicBedrockMantle` clients are for Amazon Bedrock, a separate product.